**Comparing the two components of Facebook Ads by Markifact**

The Claude marketplace plugin Facebook Ads by Markifact includes a Markifact connector, which connects to api.markifact.com, and two named components, `facebook-ads` and `getting-started`. One component is for the advertising work and the other is for learning how the plugin operates.

| | `facebook-ads` | `getting-started` |
|---|---|---|
| Purpose | Working with Facebook Ads through Markifact | Learning how to use the Markifact plugin |
| Scope | Meta Ads Manager, including Instagram ads | Discovering and running marketing operations, selecting connections and accounts, working with files |
| Listed uses | Facebook Ads reports, account audits, creative fatigue and wasted spend reviews, audiences, lead forms | Onboarding, or guidance on the plugin's workflow |

The description of `facebook-ads` treats Facebook Ads as Meta Ads Manager with Instagram ads included, so Instagram ads fall within this component. Its listed uses mix reporting and review tasks (reports, account audits, and reviews of creative fatigue and wasted spend) with work on audiences and lead forms.

By contrast, `getting-started` is instructional. It teaches three things: how to discover and run marketing operations, how to select connections and accounts, and how to work with files. Its description says to use it "for onboarding or guidance on the plugin's workflow."